**Questions and answers: auto mode and blocked outside reads in Claude Code**

*What does `permissions.blockReadsOutsideWorkingDirectories` affect?*
This setting, available in Claude Code v2.1.257 or later, makes two kinds of command prompt. The first is a recognized file-reading Bash command, such as `cat`, aimed outside the working directories. It prompts even in `bypassPermissions` mode, and an unsandboxed retry can prompt too. The second is an untraceable command, meaning one that the shell parser can't follow, such as a subshell or several directory changes.

*My untraceable command touches only project files. Why the prompt?*
Naming only paths inside your working directories doesn't exempt it. The prompt goes away when the command runs in the sandbox and the sandbox enforces the block.

*Does auto mode remove these prompts?*
It can. Auto mode uses a classifier model to review actions in your place, and what it reviews here depends on your connection and on server-side review.

*What happens on a direct connection to the Anthropic API?*
With server-side review, the classifier handles both kinds of command, except unsandboxed retries. The same can hold in plan mode while the classifier is reviewing commands.

*And through a cloud provider, an LLM gateway or proxy, or a Claude apps gateway?*
There, or whenever server-side review is absent, Claude Code can still ask you about either kind. The classifier can take over a recognized file-reading command when two conditions are both met: the command runs in a sandbox that enforces the read block, and `sandbox.autoAllowBashIfSandboxed` is `true` in your user settings, managed settings, or the settings passed with `--settings`.

*Can certain paths be left out?*
Yes. On a path exempted by `permissions.blockReadsExemptPaths`, some file-reading commands such as `cat` follow your permission rules and mode.